MyGeotab MCP, the Claude marketplace plugin that brings MyGeotab fleet data into Claude, lists 24 tools on its page. Among them are `Add`, `Get`, `GetCountOf`, `GetEntity`, `ListEntities`, `AskDataAgent` and `GetSkill`. The tools appear in alphabetical order, beginning with `Add` and ending with `ListEntities`, and each is given by name only.